Tomás manages cloud resources for a video-editing startup that keeps its encryption keys in Google Cloud. He wants the startup's Claude Workspaces to use one of those keys, and he is about to type in the short label he normally calls it by.

The Claude API's Create External Key endpoint, `POST /v1/organizations/external_keys`, accepts Google Cloud KMS keys. It creates an external key config, the organization-level record that Workspaces attach to for encrypting their data. For Google Cloud, `provider_config` has two fields: `type` set to `"gcp"`, and `key_name`. The `key_name` value is the full resource name of the Cloud KMS key, so Tomás should copy the complete resource name in place of his short label. The key is the startup's own, so he omits `user_profile_id`.

```json
{
  "provider_config": {
    "type": "gcp",
    "key_name": "<full resource name of the Cloud KMS key>"
  }
}
```